**Q: Short hostnames like `proxy` will break on Docker Compose after we upgrade self-hosted Claude Managed Agents from 0.17.0, so I plan to replace them all with full domain names. Good plan?**

Only for some of them. Dotless hostnames do stop resolving after an upgrade from 0.17.0 or earlier, but the fix depends on where the name appears.

Keep the name if it's in an `issuer_url`, a vault credential, or a URL that an existing session uses, because tokens and credentials depend on it. In `docker-compose.yml`, map it to its address under `extra_hosts` for `cma-server`, and do the same for any `cma-egress` service.

Every other dotless name for an outside host should become the fully qualified name.